# Moments in the life of a claude-for-manufacturing NCR

The nonconformance report (NCR) contract, version 4, in the claude-for-manufacturing plugin ties several duties to particular moments between `ncr-writeup`, which emits the report, and `root-cause-capa`, which consumes it.

**The defect is found.** `found_at` records this time.

**The report is written.** The search for earlier occurrences runs now rather than on request, since detection is the only moment when anyone is looking. The boolean `history_searched` is required. `related_records`, marked Degrades rather than Required, gives each match's ref, date, what matched and whether the fix held.

**Containment is recorded.** The `containment` list has one entry per location, ordered by urgency, and addresses all five location types even at zero quantity. A missing location would be read as "no parts there" instead of "not checked."

**A customer location is still unverified.** If `escape_occurred` is false only because that location is `checked: false`, and shipment is plausible, `escape_possible` is true. Plausibility rests on orders for the suspect parts promised before today, a shipped or partly fulfilled status, or a customer named on the NCR. `verify_shipment_action` is then required and names the check, as in "Confirm in NetSuite or with shipping whether any of WO-88412/413/414 shipped on Example Hydraulics's 7 and 19 Sep orders".

**Containment first places parts at or past a customer.** `escape_detected_at` captures this time, separately from `found_at`.

**The report is approved.** Under rule 8 of the shared contract rules, the required `approval_state` is `draft`, `approved` or `rejected`. The NCR cannot proceed down the chain until `approved_by` and `approved_at` are filled in.